The owner of a one-person repair stall has a dead laptop on the bench, a fault he cannot place, and no senior colleague to ask. Wrench Board was built for people in his position: it helps independent technicians figure out complex repairs. It won second place in Anthropic's Built with Opus 4.7 Claude Code hackathon, whose winners Anthropic profiled on June 15, 2026.

Its creator, Alexis Chapellier from Reignier-Ésery, France, knows the trade from the inside. He spent years fixing electronics before creating RepairMind, an AI-powered management platform for repair shops. Wrench Board was his hackathon project, aimed at the diagnosis itself. Chapellier said the hackathon was "proof that a self-taught person coming out of a repair shop can ship an ambitious system in five days."